Fifty exported Access Transparency events sit in a file on the laptop of an engineer at a 3D-printing service. She wants to test them against the log but worries about disturbing the hourly job's saved progress.

`axt-verify`, Anthropic's verifier for the Access Transparency transparency log (beta), has a command for that case. `axt-verify events FILE` takes events already held, such as an auditor's sample or one's own export, and proves that each is still committed in the log under the current checkpoint, the latest signed commitment to the log's contents. It neither reads the Activity Feed nor touches the state file, so the hourly job is unaffected.

A second narrow command helps when she cares only about the log itself. `axt-verify checkpoint` performs just the checkpoint and append-only steps that a full `run` begins with, and skips the per-event work.